A support engineer at an education startup has been handed the ID of one token issuer in her company's Claude API organization and wants to look at that one entry without pulling the whole list. The Get Federation Issuer endpoint does this. She places the ID into the path where `{federation_issuer_id}` appears and sends a `GET` request:

```
GET /v1/organizations/federation_issuers/{federation_issuer_id}
```

Leaving the ID off would call the list endpoint instead, so the final path segment is what selects a single federation issuer. Reading one issuer has the same authentication requirement as changing one: an OAuth access token with the `org:admin` scope. She can obtain it with `ant auth login --scope org:admin` or through a workload identity federation rule, and her Admin API key would not be accepted.